**Q: What does a company actually get if it's accepted into Claude Startups?**

Four benefits headline Anthropic's October 6, 2026 description of Claude Startups, its program for founders building companies on Claude. Members get a year of the Claude Team plan, API credits, special offers on tools that help with running an AI-native company, and office hours with Anthropic's Applied AI team. Some of these come with conditions. The free year of Claude Team covers up to five Premium seats and is for companies new to Team, while the API credit is a one-time $1,000. The tool offers come from partner companies and are subject to their terms. Anthropic's October 13, 2026 update said the current cohort was full and new applications were not being accepted at that time.